Retail, travel, telecom and entertainment are the four industries for which Anthropic showed reference implementations of commerce agents. A team working in one of those sectors can find the material in an on-demand session led by Ali Shazal, Applied AI at Anthropic, which also presented the company's new blueprints for consumer and merchant agents. That session is the webinar "Building Claude Commerce Agents."